**What a work queue statistics request carries**

One string in the URL path selects the environment whose work queue is being inspected, and that string is the `environment_id` parameter. No other path parameter exists for this call. A request may also carry the headers `anthropic-workspace-id`, `anthropic-version` and `anthropic-beta`, the last of which takes an array; all three are marked optional. These inputs belong to Get Queue Statistics, the beta Claude API endpoint at `GET /v1/environments/{environment_id}/work/stats`.